**Q: I've been stitching long outputs together by pasting the partial reply back in as the final assistant message. On Claude Sonnet 5.5 I get a 400. Would Opus or Fable handle it?**

Switching won't fix it. Claude Opus 5.5, Claude Sonnet 5.5, Claude Fable 5.1 and Claude Haiku 5.5 all return a 400 error when a Claude API request ends with an assistant message. What you're doing is prefill continuation, where the cut-off text is sent as the last assistant message for the model to extend, and none of those four models allow it. Only the legacy Claude Haiku 4.5 accepts that request shape. On Claude Sonnet 5.5, ask for the remainder in a new user turn, for example "Continue exactly where you left off."